**Listed versions after a failed upload: what do I do with the result?**

Create a version in the Claude Platform Plugins API failed with a 5xx. I listed the versions newer than my recorded `latest_version_id`. If mine isn't there, a resend can't produce a duplicate, right?

**Answer:** It still can. If one of the newer versions is yours, go on with it and skip the resend. If none is yours, send the upload again, but know that the first attempt might be stored after all. In that case the plugin ends up with two identical versions.

The Plugins API has no `Idempotency-Key` support on any endpoint, and a single version cannot be deleted, so the listing check lowers the chance of a duplicate without removing it.